`auto` limits how far your stated intent reaches in Claude Managed Agents (beta). Under this permission policy the server evaluates each tool call before it runs, and what you post in `user.message` events can lead it to allow a call it would otherwise deny. Some calls, however, are evaluated as high-risk no matter who asks. A request in a `user.message` will not unlock those.